**Q: My app builds its Anthropic Sandbox Runtime (srt) options from a few different places. I've locked down who can set `allowNestedUserNamespaces`, but I suspect another combination of options gets the same result on Linux. Am I right?**

You are. Setting `allowAllUnixSockets` and `enableWeakerNestedSandbox` together leaves the namespace limit off, as `allowNestedUserNamespaces` does. The first option takes the seccomp helper out of the chain, so srt would fall back to bubblewrap's `--disable-userns`, and that fallback requires the second option to be off. With both set, nothing stops the sandboxed command from creating a user namespace, from which the read-only bind mounts behind write denies can be removed.

The srt README advises that an application taking options from several sources should trust whoever may set those two as far as whoever may set `allowNestedUserNamespaces`.